Marisol runs a small architecture practice, and she has started handing routine work to AI agents. Her trouble is that the people in her office work in one set of apps while the agents sit somewhere else, so she spends her days copying results from one side to the other. She wants a single place where staff and agents work together.

Ambiguous is a plugin listed in the Claude marketplace that is aimed at this situation. Its listing describes it as "the workspace built for human-AI collaboration," with apps designed so that work flows between a team and its agents. To use it with Claude, Marisol opens the Ambiguous page at claude.com/marketplace/plugins/ambiguous and chooses the "Add to Claude" option, which opens in a new tab.